One required string is all the input that the example calculator accepts in the Claude Cookbook "Tool evaluation" notebook (September 10, 2025). The parameter is called `expression`, and it is declared under `properties` in the tool's `input_schema` and repeated in the `required` array. The tool's `name` is `calculator`, and both `description` fields are empty strings. In the notebook's Python code, this definition is assigned to the variable `calculator_tool`.

```python
calculator_tool = {"name": "calculator", "description": "", "input_schema": {"type": "object", "properties": {"expression": {"type": "string", "description": ""}}, "required": ["expression"]}}
```